**As ChatAndBuild grows, which areas of Claude's capabilities is it stretching?**

Anthropic's case study names three directions. As ChatAndBuild scaled toward millions of what the case study calls NFAs, the company was pushing Claude's capabilities in persistent learning, cross-agent collaboration and complex reasoning chains, which the case study characterizes as novel directions. ChatAndBuild is an AI-powered no-code app development platform on which users create AI applications and agents through natural language. This work appears in the case study as part of the company's forward-looking vision, described as extending beyond its achievements at the time.